The Web Component View preflight runbook in the Zoom plugin for Claude (Anthropic's knowledge-work-plugins repository) has eight numbered parts. The first five are confirmations: integration surface, required credentials, lifecycle order, event/state handling, and cleanup and upgrade posture. Part six is a set of quick probes, part seven is a fast decision tree that maps symptoms to causes, and part eight lists source checkpoints, which are links to official Zoom docs and paths to raw docs in the repository.